A portfolio described as "high volume" with no matter workspaces set up is one sign of a practice profile that contradicts itself; a defense-only outside counsel roster next to a plaintiff-only side is another. When an edit would create that kind of mismatch, Claude is directed to point out the tension to the user. The instruction is one of the guardrails in the customize skill of the litigation-legal plugin, found in Anthropic's claude-for-legal GitHub repository.